Editors at a small newspaper complain that the drafting assistant sometimes ignores them. Diego, who built it on the TypeScript Agent SDK, knows that his `UserPromptSubmit` hook blocks certain prompts, but his interface displays only assistant replies, so the reason never reaches the screen.

He needs to handle `SDKInformationalMessage`, a generic text banner with `type: "system"` and `subtype: "informational"`. It carries warnings, notices and other non-error status lines that Claude Code raises, along with hook feedback such as the block reason from a `UserPromptSubmit` hook. The application should render `content` as plaintext at the given `level`, which is one of `"info"`, `"notice"`, `"suggestion"` or `"warning"`.

```typescript
// inside the loop over query() messages
if (message.type === "system" && message.subtype === "informational") {
  console.log(`[${message.level}] ${message.content}`);
}
```